The editor of a birdwatching field-guide app keeps a table of how each Claude API feature treats data. Species chapters often get cut off, so she adds Resumable Messages, the beta (header `resumption-2026-10-08`) that lets a long response pause and finish in a later request through a resumption token. It is eligible for zero data retention (ZDR). She assumes that enabling it will carry that eligibility over to her Message Batches jobs and to message threads.

It doesn't. Message Batches and message threads aren't eligible for ZDR, and the answer is identical with Resumable Messages enabled or disabled. Her table needs separate rows: Resumable Messages are ZDR-eligible, with the model's own data retention requirements still applying, while threads and batches are ineligible in both configurations.